Data sharing and request-response logging are two independent settings on Claude Models on Google Cloud (Google managed). Logging records prompts and completions without giving Google or Anthropic access, while data sharing gives Anthropic access to Claude Opus 5.6 prompts and responses. Both are changed through `setPublisherModelConfig`. When a request is meant to alter logging and data sharing should stay on, include `updateMask` with the value `loggingConfig`.